**Q: Support keeps asking me for a customer's bucket IDs on Enterprise Frontier Safeguards. I'd love a tiny Python script to hand them. What would it look like?**

With Anthropic's Python SDK, it's a list call and a loop:

```python
client = anthropic.Anthropic()

for storage in client.beta.organization.external_storage.list(
    user_profile_ids=["uprof_011CZkZCu8hGbp5mYRQgUmz9"],
):
    print(storage.id)
```

External Storage is the Admin API's term for registered buckets, and the method sits under `client.beta.organization`. Swap in the customer's own user profile ID, and the script prints the ID of each bucket registered for them. It needs an Admin API credential to run. `user_profile_ids` holds up to 10 IDs, and an empty entry matches storage that your organization holds itself.